Up to 100 past session transcripts, and at least one, can be searched for patterns and insights in a single Claude Managed Agents job, with the findings worked into a reorganized version of an agent's memory. That job also needs a pre-existing memory store, whose contents Claude checks, strips of duplicates and restructures. This pairing of one store with 1 to 100 sessions defines a dream, which runs asynchronously and is in research preview on the Claude API.